**All or nothing for URLs in user messages**

Fetching links that appear in the text of a user's message is an all-or-nothing choice for a Managed Agents agent on Amazon Bedrock. The `only` and `except` lists that `server_tool_results` accepts for web search and web fetch results have no counterpart here, which leaves `all` and `none`. The attribute that holds the choice is `user_input`, found under `web_fetch.url_sources` in the Anthropic Terraform provider's `anthropic_beta_bedrock_agent` resource.

```terraform
url_sources = {
  user_input          = { all = {} }
  server_tool_results = { except = { tools = [{ name = "web_fetch" }] } }
}
```